For a purchase that Claude Duet paid for with Shop Pay, Shopify's wallet, the store you bought from handles refunds, returns, and problems with the order. You contact that store directly. Questions about the Shop Pay account or a charge are a separate matter and go to Shop support. Claude Duet is a research preview for Pro and Max plans in the US.